**Q: Security made us revoke a GitHub token that a running Claude Managed Agents session uses for its repo. Do I have to tear the session down and rebuild it in Java?**

No. A repository mounted on a session is a session resource, and the Anthropic Java SDK lets you update that resource with a fresh token. Call `client.beta().sessions().resources().update(...)` (Managed Agents sits under the beta namespace) and give it the new `authorizationToken`:

```java
import com.anthropic.models.beta.sessions.resources.ResourceUpdateParams;

client.beta().sessions().resources().update(repoResourceId, ResourceUpdateParams.builder()
    .sessionId(session.id())
    .authorizationToken("ghp_replacement_token")
    .build());
```

Here `repoResourceId` is the ID of the mounted repository resource, which you can look up with `client.beta().sessions().resources().list(session.id())`.